**`requested_not_driving` on the manifest**

`requested_not_driving` is the manifest entry where the design-space-explore skill, in Anthropic's Claude for Manufacturing plugin, names CAD parameters that were requested but can't be honored because they do not drive geometry. Finding such a parameter is not a reason to abandon the run. Variants are still generated for the parameters that do drive geometry. The entry allows `trade-study-report` to state that part of the requested design space was not actually explored, rather than silently reporting fewer rows with no explanation.